**Briefing: what the Zoom plugin's Probe SDK source map lists**

The Zoom plugin is a partner-built Claude plugin in Anthropic's `knowledge-work-plugins` GitHub repository, located at `partner-built/zoom-plugin`. Its README describes it as a plugin "for planning, building, and debugging Zoom integrations." One of its skills, `probe-sdk`, covers Zoom's Probe SDK, and that skill keeps a reference file called `source-map.md` that lists crawled Zoom documentation and an external validation source.

The file, titled "Probe SDK Source Map", has two parts.

**Crawled docs.** Five Markdown files are listed under the heading "Crawled Docs (local raw-docs)". All of them sit below the local folder `tools/zoom-crawler/raw-docs/`, and the next folder in each path is the Zoom domain the page came from. One file comes from developers.zoom.us:

```
tools/zoom-crawler/raw-docs/developers.zoom.us/docs/probe-sdk/get-started.md
```

The other four come from marketplacefront.zoom.us:

```
tools/zoom-crawler/raw-docs/marketplacefront.zoom.us/sdk/probe/index.md
tools/zoom-crawler/raw-docs/marketplacefront.zoom.us/sdk/probe/Prober.md
tools/zoom-crawler/raw-docs/marketplacefront.zoom.us/sdk/probe/Reporter.md
tools/zoom-crawler/raw-docs/marketplacefront.zoom.us/sdk/probe/global.md
```

**External validation.** A second heading, "External Validation Source", holds exactly one entry, `zoom/probesdk-web`. It is kept apart from the five crawled pages and is not given as a path under the crawler folder.

In total, the `probe-sdk` skill's map has six entries: the Probe SDK get-started page, the index, Prober, Reporter and global reference pages, and `zoom/probesdk-web` for validation. The map itself is found in the repository at `partner-built/zoom-plugin/skills/probe-sdk/references/source-map.md`.